Every morning Kenji, a mobile developer, has to give his team a short report on what he has been working on. He often forgets the details, even though much of his work was discussed in messages he exchanged in the team chat.

The Slack plugin for Claude Code includes a slash command for this daily report, commonly called a standup update. `/slack:standup` generates the update based on the user's recent Slack activity, which in this case means Kenji's own. It takes no argument, so he types only the command:

```
/slack:standup
```

Among the plugin's five commands, this is the only one without a parameter. The others expect a channel name, a list of channels, or a topic, as in `/slack:find-discussions <topic>`. The plugin sits under `partner-built/slack` in Anthropic's knowledge-work-plugins GitHub repository.